Someone gathering values for a Zoom Virtual Agent integration has two places to look. App credentials are held with the OAuth app in Zoom Marketplace, while campaign and entry settings for Virtual Agent sit under AI Management in the Zoom admin portal. These locations are given by the partner-built Zoom plugin for Claude, in the environment-variables reference of its virtual-agent skill, hosted in the anthropics/knowledge-work-plugins repository on GitHub.